To read a list of RBAC (role-based access control) Groups into a Terraform configuration, the Anthropic Terraform provider offers a data source whose results arrive in a read-only attributes list called `items`. That data source is named `anthropic_beta_rbac_groups`. The provider is published under the source address `anthropics/anthropic`, its only official address, and is in public beta, so Anthropic warns that continued development may bring breaking changes.